**Q: A 135K-token CSV came back from a tool and my agent is done with it. clear_thinking or clear_tool_uses?**

Use `clear_tool_uses`. The two context editing edits on the Claude API (beta `context-management-2025-06-27`) target different content: `clear_tool_uses` removes older tool results, while `clear_thinking` removes thinking blocks from prior turns. Your CSV is a tool result, so clearing thinking blocks would leave it in place. The Claude Cookbook's cost optimization notebook (August 9, 2026) faced the same case with a claims ledger and chose tool clearing at a 150K-token trigger. When the edit fired, context fell from 149,850 to 14,799 tokens, and the run was 12% cheaper than the unmanaged one. Each clear invalidates the prompt cache from the edited point forward.